Write access to a repository can become reachable in a security scanning job when two things coincide: `id-token: write` is granted and the Claude GitHub App is installed. In that case, a step running outside the scan's sandbox can obtain the App's token, which is able to write to the repository. Installation is therefore advised only when a different Claude feature calls for it, since the Claude Security GitHub Action works without any GitHub App.